Shoppers at an aquarium supply store ask a chatbot which fish can share a tank, and the backend attaches the same long care manual to every single Claude API call. The developer is tired of shipping an unchanged PDF over and over.

The Files API removes the repetition with a create-once, use-many-times approach. The manual is uploaded once to Anthropic's secure storage and receives a unique `file_id`. Each Messages request then points to it:

```json
{
  "type": "document",
  "source": {
    "type": "file",
    "file_id": "file_011CNha8iCJcU1wXNR6q4V8w"
  }
}
```

Reuse depends on the file staying stored. Files are retained until they are explicitly deleted or reach their configured expiration, so the Files API is not eligible for zero data retention (ZDR). When a new edition of the manual comes out, the developer uploads it, switches to the new ID, and deletes the old file.